**Q: We're a nonprofit on a discounted Claude Team plan with three Standard seats and two Premium seats. Does each person get their own API credit, and do we get less because of the discount?**

The discount doesn't reduce it, and the credit isn't split by person. Team plans, including the discounted Nonprofit and Scientists plans, earn monthly Claude Platform API credit of $20 per Standard seat and $100 per Premium seat. Credits for all seats are pooled into one monthly balance, capped at $500. Your team gets 3 × $20 plus 2 × $100, which is $260 a month. The pool is calculated from the seats on the plan at the time the credits are granted.